The `--user-data-dir` value on the `msedgewebview2.exe` command line shows which storage folder Office currently uses for Claude for M365 on Windows. To read it, an administrator opens only the affected Office app and the Claude pane, sends a test message, and runs this in PowerShell while the pane stays open:

```powershell
Get-CimInstance Win32_Process -Filter "Name='msedgewebview2.exe'" |
  Select-Object -ExpandProperty CommandLine |
  Select-String -SimpleMatch 'Wef\webview2'
```

The add-in's active store is in the `Default\IndexedDB` folder inside the folder that the value names.